Eval results should drive the move to Anthropic's top generally open model. The recommended order for most workloads is to build on Claude Opus 5.6, rerun the evals at a higher effort setting, and escalate only if scores remain inadequate. The escalation target is Claude Fable 5.2 (`claude-fable-5-2`), the current Fable, which is designed for hard reasoning and long-horizon agentic tasks and is available to all customers.